**Batch size and batch ID in a trace**

How many items went into a new Message Batches API batch is visible only on the `create` span, where the integer `anthropic.message.batch.request_count` gives the length of the `requests` array. To follow one batch across calls, use `anthropic.message.batch.id`, which names the batch acted on or the one just created. Expect no ID on `list` or when `create` fails. Both attributes belong to the `anthropic.messages.batches.<method>` OpenTelemetry spans from the Claude API and the Anthropic SDK.